With the tech lead of an auction-catalog tool away on sabbatical, her deputy needs a higher level of access in that project's Claude workspace. He is already a member there, so the task is to change his role.

The Admin API's Python method for this is `client.organization.workspaces.members.update`:

```python
client = anthropic.Anthropic()

member = client.organization.workspaces.members.update(
    "user_01WxYzAbCdEfGhJkMnPqRsTu",
    workspace_id="wrkspc_01JwQvzr7rXLA5AGx3HKfFUJ",
    workspace_role="workspace_admin",
)

print(member.user_id, member.workspace_role)
```

Argument order is the detail to watch. Here the positional argument is the `user_...` ID, and the workspace is passed by keyword as `workspace_id`. The sibling methods `add` and `list` put the `wrkspc_...` ID first. In a Claude Console organization, run the update with an access token in `ANTHROPIC_AUTH_TOKEN` and no `ANTHROPIC_API_KEY`, because the SDK prefers the key whenever both are set.